**`tracerProvider(...)` and `contentMode(...)` on the Anthropic Java client**

`tracerProvider(...)` gives an Anthropic Java SDK client a specific OpenTelemetry tracer provider, and it is called on the `OpenTelemetryOptions` builder. `contentMode(...)` selects a value of `OpenTelemetryContentMode`, such as `CONTENT`, and it sits one level deeper, on the builder of the nested `traces()` options. Both builders below start from `OpenTelemetryOptions.fromEnv()`.

```java
var envOptions = OpenTelemetryOptions.fromEnv();
var client = AnthropicOkHttpClient.builder()
    .fromEnv()
    .openTelemetry(envOptions.toBuilder()
        .tracerProvider(tracerProvider)
        .traces(envOptions.traces().toBuilder()
            .contentMode(OpenTelemetryContentMode.CONTENT)
            .build())
        .build())
    .build();
```